**Q: I'm paging through Claude Tag Slack channels with inherited settings switched on. I take it I have to keep that flag the same on every page?**

Correct. In the Claude API beta's List Slack Channels endpoint, GET `/v1/organizations/claude_tag/slack_channels`, a `page` cursor resumes only a request with the same `include_inherited`, so a cursor from a request with `include_inherited=true` has to be sent with `include_inherited=true` again. With that value, each channel's `settings` holds what applies in the channel. Your code should also handle a 503: if a settings level could not be read, the request fails with that status rather than resolve against the unreadable level.